**Three ways a skill description goes wrong**

Vagueness, absent triggers and overly technical wording are three faults to check for when writing the description of a Claude skill. Triggers are the conditions or user phrases that say when the skill should be used. "Helps with projects." illustrates vagueness. "Creates sophisticated multi-page documentation systems." has no triggers. "Implements the Project entity model with hierarchical relationships." is too technical and gives no user triggers either. All three are Anthropic's examples of bad descriptions, listed in "The Complete Guide to Building Skills for Claude".